A developer working on Claude Platform on AWS, on Claude Models on Google Cloud (Anthropic managed), or directly on the Claude API can register an end user's credentials once and attach them to agent sessions without running a separate secret store. On all three platforms this capability comes in beta through the Managed Agents API, and the feature is called vaults.